Sofia is a technical writer who looks after her company's self-service help pages, including translated versions. Her colleagues talk about handling Zendesk tickets from Claude, and she wants to know whether the same plugin has anything for articles.

It does. Zendesk MCP Bridge, a Claude marketplace plugin that brings live Zendesk Support workflows into Claude, lists seven help center tools:

```
C_helpcenter_createArticle
C_helpcenter_listArticles
C_helpcenter_listCategories
C_helpcenter_listSections
C_helpcenter_showArticle
C_helpcenter_updateArticle
C_helpcenter_updateTranslation
```

Going by the names, three of them list things: articles, categories and sections. One shows an article, one creates an article and one updates an article. The last, `C_helpcenter_updateTranslation`, updates a translation. All seven share the prefix `C_helpcenter_`. To use the plugin, Sofia needs enrollment in the Zendesk Bridge Open EAP, and she would work under her existing Zendesk account and permissions.